**Logging best practice for Java MCP servers**

The recommended logging practice for a Java Model Context Protocol (MCP) server has two parts. First, use a logging library whose output goes to stderr (standard error) or to files. Second, confirm that every logging library configured in the project will not write to stdout (standard output). The second check matters most for STDIO-based servers, where any write to stdout corrupts the JSON-RPC messages and breaks the server.